Six kinds of Zoom Events report are grouped under one pair of classic OAuth scopes: event registrations, event attendance (Live or Lobby), session attendance, event survey, chat transcripts and custom reports. An app that retrieves any of them uses an API listed under `zoom_events_reports:read` and `zoom_events_reports:read:admin` in `classic-scopes.md`, the scope reference bundled with the Zoom plugin in the anthropics/knowledge-work-plugins repository.